**Q: My conversations with Claude through the beta Messages API get long. If I ask for a summary of the whole thing, what do I get back and how do I use it afterward?**

The option you want is `BetaSummarizeCompaction`. It compacts the whole conversation and returns a signed `compaction` block, and that block comes back alone, with nothing else beside it. To carry on, a later request sends the `compaction` block back as the first item in `messages`, where it stands in place of the messages it summarizes. The original messages covered by the summary are therefore left out of that later request, and the signed block occupies the first position instead of them.